**Sort order of List Tunnels**

List Tunnels (`GET /v1/tunnels`) in the Claude API's Tunnels API orders its results by creation time, newest first. In terms of response fields, the `data` array is sorted by `created_at` descending. The endpoint is part of a research preview that requires the `anthropic-beta: mcp-tunnels-2026-06-22` header and may change without a deprecation period.